**Every Monday I lose the morning stitching together our marketing numbers. Could Claude Cowork do that on repeat?**

Yes. In Claude Cowork you schedule a report once and receive it daily, weekly or monthly; Claude pulls the numbers, compares them with the previous period and builds the deck. Anthropic's example prompt on the Cowork product page is close to your case. It begins, "Every Monday morning, build last week's marketing readout," and pulls web views and signups from Amplitude, plus newsletter, social and webinar numbers from Marketing/Channel-tracker in Drive. It asks for a comparison with the week before, flags on anything that moved more than 10%, and a save to Marketing/Weekly in Drive.